A landscaper with a Claude Pro subscription has muddy hands most of the day and would rather speak her questions into her phone than type them. She is curious what information is gathered when she talks to the app, and whether it knows where she is as she moves between job sites.

The Claude mobile apps offer dictation, which is speaking in place of typing. The Anthropic Privacy Center (privacy.claude.com) answers her two questions in separate articles within its Consumers collection, which covers the Claude Free, Pro and Max plans. For speech, she should open "What personal data is collected when using dictation on the Claude mobile apps?" For her whereabouts, the article to read is "Does Claude use my location?"